An oncology pharmacist reading about computer-designed proteins has a simple test in mind: would the scoring method have spotted drugs already on the market for that target? For the Binder Gauntlet screen, documented in `binder-gauntlet/backtests.md` in Anthropic's life-sciences repository, three known PD-L1 binders were missed. The screen averages the interface confidence (ipSAE) of three structure predictors, and on that mean these three scored like non-binders. The single-domain antibody KN035 scored 0.10. Atezolizumab's Fv, its variable region, built as a single chain in two orientations, scored 0.05 and 0.07, and durvalumab's Fv scored 0.08 and 0.01. Two of the misses are the Fvs of marketed anti-PD-L1 antibodies. The third, KN035, is the binding domain of another one, envafolimab, which is approved in China. All of these values are computed confidences, and no protein was assayed.